Keeping an MCP server's tools out of members' hands in the Claude for Microsoft 365 add-in means withholding the whole server: remove it in the Enterprise Admin Console, or omit it from the server list in a group's permission policy. An admin can't offer the server while forcing approval of every call. The reason is that the console has no setting to take the "Always allow" button (for example, "Always allow FactSet tools") off the connector's approval card, and a member who selects it stops being asked about that server's tools.